**Worked example: a grade 4 comprehension lesson with no reading data**

Suppose a grade 4 teacher uploads a reading comprehension lesson, asks for below, at and above versions, and supplies no assessment results. This is how the English language arts reference of Anthropic's `k12-lesson-differentiation` skill, in the repository anthropics/k12-teacher-skills, tells Claude to handle it.

*Choosing the profile.* Grade 4 falls in the 3–5 band, where the default below-level student has a fluency ceiling: decoding accuracy is adequate but automaticity is low. The plan should therefore give priority to structures that support fluency, namely read-aloud permission and partner or echo reading, alongside comprehension scaffolds. Pre-teaching vocabulary is the second lever.

*Checking the lesson's primary skill.* Without formative data, Claude is to assume gaps in the most proximal (closest) prerequisite for the lesson's main literacy skill. For this comprehension-focused lesson that means vocabulary and fluency. Had the lesson focused on writing, the assumed gaps would be organizational and sentence-level structure.

*Applying universal supports.* The Universal Design for Learning (UDL) defaults are sentence supports and a vocabulary glossary. They belong in the At and Above student materials as well as the Below one, a requirement the reference ties to rubric item O5.

*Following up.* Once the tiered plan exists, Claude should ask this teacher specifically for oral reading fluency (ORF) scores, running records or phonics screener results. For grades K–5 the follow-up is not optional, since the default plan is a best guess. If the data showed a decoding gap and not a comprehension gap, the entire scaffold approach would change. In the reference's words, "Comprehension scaffolds built for a decoding-gap student waste instructional time."